A poor velocity signal is defined by two symptoms in the veloVI reference of the scvi-tools skill, part of Anthropic's bio-research plugin: the streamlines look random or chaotic, and the result has no correlation with known markers. The reference offers three possible explanations for such an RNA velocity result. There may be insufficient unspliced reads (unspliced RNA is newly transcribed and still contains introns), the cells may be at steady state, or there may be technical issues.